**I expect to run a lot of similar county research over time. If I teach MAIA something in one project, it can carry over to the next one, right?**

It can, provided you save it. The MAIA connector for Claude lets you store two kinds of material: notes and reusable skills. MAIA, the geospatial research engine for questions about places in the United States, then uses what you saved in later projects, a project being the map and table that MAIA builds as an answer. Three of the connector's tools have names tied to memory and skills: `save_to_maia_memory`, `save_skill` and `list_skills`.